Some researchers want AI help with an analysis while keeping sensitive data to themselves. Others want answers they can verify because the code, the assumptions and the sources are visible, or want to delegate an entire workflow and then test how trustworthy the output is. All three skills are learning outcomes of AI Fluency for Scientists, a beta course on Claude Academy.